Creating the client and sending the request are the two steps whose errors the Rust quickstart for the Claude API hands back out of `main`. Each carries a `?`:

```rust
let client = Client::from_env()?;
// ... build params ...
let message = client.messages().create(params).await?;
```

Only the second line has `.await`. If neither step fails, the program reaches its final expression, `Ok(())`. The signature surrounding them in this Anthropic Rust SDK program is `#[tokio::main] async fn main() -> anthropic::Result<()>`.